"What stops some other job in our cluster from acting as the subtitle translator?" The question comes up while a streaming startup reviews its keyless access to the Claude API.

Under Workload Identity Federation, Anthropic makes two checks when a workload exchanges its JWT. It verifies the JWT against the issuer's JWKS, the set of public keys that belongs to the registered identity provider. It also tests the JWT against the match conditions of the federation rule named in the request, and every configured matcher must pass. A job whose claims do not fit the translator's rule gets no token from that rule.

When both checks succeed, Anthropic returns a short-lived token of the form `sk-ant-oat01-...`. That token acts on behalf of the rule's target service account, the named non-human identity inside the startup's Anthropic organization.